Your choice of executor, the model that does the task and asks for guidance, can rule out ever reading that guidance. In the advisor tool, a beta on the Claude Messages API, certain executors pair only with advisor models whose output is encrypted. Check model compatibility before building a feature that shows the advice. A Claude Sonnet 5 executor can use `claude-opus-4-8`, for instance, and your code can read what comes back. What you need is a plaintext advisor, one returning `advisor_result`, that your executor accepts.